The replacement procedure for an Admin API key, the key that manages and reports on an organization on Claude Platform, is the same for both kinds of key: the Console Admin API key and the Enterprise Admin API key.

1. Create a new key, using the steps for your kind of organization.
2. Switch your program to the new key and check that its calls succeed.
3. Delete the old key.

A key that also reads other organizations has its own creation process, under Centralized Management.